Some retention on the Claude API applies no matter which arrangement an organization holds with Anthropic. A legacy zero data retention (Legacy ZDR) agreement, which otherwise keeps prompts and responses from being stored at rest after the response, does not override it. The two categories that Legacy ZDR does not cover for this reason are flagged content and legal holds.